**Do Claude Code cloud tasks run one at a time?**

*I just submitted a task at claude.ai/code and have two more unrelated ones. I've been assuming there's a queue and I should wait. What happens after I press Enter, anyway?*

There's no need to wait. Every task you submit gets its own Claude Code cloud session and its own branch, so you can start the second and third while the first is still running.

After you submit, Claude clones the repositories you selected, runs your setup script if one is configured, and starts working. Each session counts toward your plan's usage limits alongside the rest of your Claude and Claude Code usage, with no separate charge for the cloud VM.